Before recommending any training to his team, Daniel, an IT administrator at a logistics firm, checks what it contains. His worry is that a course about working with AI will be all philosophy, with nothing technical or practical for people who use these tools at their desks.

For Claude Academy's course "AI Fluency: Framework & Foundations," the answer is that it includes both sides. The course goes through each of the core competencies of AI Fluency, known as the 4Ds: Delegation, Description, Discernment, and Diligence. Alongside those, it covers key technical and practical concepts. AI Fluency here means the ability to collaborate with AI effectively, efficiently, ethically, and safely. Daniel's team would need access to a language model for the exercises, but no paid subscription is required.